Offline access, in Sign in with Claude (beta), lets an app get new ID tokens after the original sign-in. One use is checking that the user's access hasn't ended. The app has to ask for it. A sign-in that includes offline access makes a sign-in connection, and both the developer and the user are able to end that connection.